Sam's deployment script checks whether an MCP tool has a user interface, and he needs it to tell a misspelled tool name apart from a tool that simply has none. With `--app-info`, which probes for an MCP App UI without calling the tool, the MCP Inspector CLI uses separate exit codes: `0` for a tool with an app, `2` for a tool with no app, and `5` for a tool that is missing.

```bash
mcp-inspector --cli node build/index.js --method tools/call --tool-name my_tool --app-info
echo $?
```

Failures of the probe itself are handled differently. An unreadable UI resource or a malformed `resourceUri` is reported in a `resourceError` field and doesn't abort the run, so when Sam probes with `tools/list`, one broken tool can't take down the whole listing.